Players of a text adventure game complain that the narrator's long scenes crawl onto the screen. The studio runs Claude Opus 5.5, likes the writing, and is willing to spend more to have it arrive sooner.

Fast mode on the Claude Platform is the way to pay for speed. On Claude Fable 5.2 or Claude Opus 5.5, the request sets:

```
speed: "fast"
```

Output then comes at up to 2.5x more tokens per second, and tokens are billed at twice the standard prices.

One design idea needs care: turning fast mode on only for dramatic scenes. Switching speed in the middle of a conversation misses the prompt cache, so that request loses the saving on the repeated story context. Choosing a speed when a play session starts and keeping it for the whole conversation avoids that miss.